**Is there a zero-downtime way to redeploy the old Managed Agents release?**

*For self-hosted Claude Managed Agents, I was hoping to swap back to the previous release without anyone noticing.*

Schedule an outage. Begin by stopping your clients, and give running sessions the chance to finish if they can. After that, shut down any workers that you started yourself.

One more step applies when the release you're returning to is 0.16.x or earlier. Copy the files that you need at this point, before that release starts, since sessions can lose their files once it does. Recovering lost files afterward is possible only on Docker Compose, so on Kubernetes the advance copy is what you rely on.